**Briefing: four Zoom Phone groups that follow a five-scope pattern**

In the granular OAuth scopes reference of the Zoom plugin for Claude (oauth skill, anthropics/knowledge-work-plugins), four Zoom Phone endpoint groups divide their core operations the same way. Each has a `read` scope with a plural `list_` resource for listing, a `read` scope with a singular resource for one record's details, and `write`, `update` and `delete` scopes on the singular resource for adding, changing and removing a record. All of these scopes are listed with either `:admin` or `:master` at the end.

**Emergency Addresses**
```
phone:read:list_emergency_addresses
phone:read:emergency_address
phone:write:emergency_address
phone:update:emergency_address
phone:delete:emergency_address
```

**Emergency Service Locations**
```
phone:read:list_emergency_locations
phone:read:emergency_location
phone:write:emergency_location
phone:update:emergency_location
phone:delete:emergency_location
```

**External Contacts**
```
phone:read:list_external_contacts
phone:read:external_contact
phone:write:external_contact
phone:update:external_contact
phone:delete:external_contact
```

**Firmware Update Rules**
```
phone:read:list_firmware_update_rules
phone:read:firmware_update_rule
phone:write:firmware_update_rule
phone:update:firmware_update_rule
phone:delete:firmware_update_rule
```

Two consequences follow for an app's scope list. First, listing records and opening one record are separate scopes: an app that shows all external contacts and then a single contact's details needs both `phone:read:list_external_contacts` and `phone:read:external_contact`. Second, adding and updating are separate too. Creating an emergency address or a firmware update rule uses the `write` scope, while editing an existing one uses the `update` scope, so "Update an emergency address" at the `:master` level calls for `phone:update:emergency_address:master`.